**Q: I just started letting the Claude app on my iPhone draft texts and add calendar events. Do I need to phrase things like commands?**

No special syntax is needed. Claude for iOS understands natural language, so you can ask conversationally, the way you would ask a person. What improves the results is being specific about what you want and including relevant details such as dates, times, and locations. "Schedule a dentist appointment for next Friday at 10 AM" gives Claude the event, the day, and the hour in one sentence, while "add my dentist thing" leaves those details open. Review the content before you send or save it, whether it is a message, an email, or an event.